**The `"Bash"` entry in `disabledBuiltinTools`**

`disabledBuiltinTools` is one of the settings that limit what Claude can do in a task in Claude Desktop on third-party platforms (3P). A task is a conversation in the Claude tab in which Claude has more tools than in a chat. Adding `"Bash"` to this setting stops Claude from running shell commands. The entry isn't confined to tasks: it applies in Code sessions as well, even though Code is separate from the Claude tab.